An engineer building an internal wiki assistant has drafted a long shell script. It makes a certificate authority, signs a server certificate, uploads the authority's certificate, fetches a token, and copies the files into place.

For MCP tunnels on Claude Platform (research preview), one command covers that sequence: `setup init`, a subcommand of the `setup` binary in the `mcp-proxy` image. It attaches to an existing tunnel, or creates one when no tunnel ID is supplied. Next it generates a CA (certificate authority) and a server certificate, registers the CA, and retrieves the tunnel token. All outputs are written to the destination named by `--output`.

```bash
docker compose run --rm setup init --api-url "$API_URL" --output dir:/path
```

The command authenticates through Workload Identity Federation, so the federation environment variables must be available to it. The certificates it generates meet the tunnel's certificate requirements automatically.